**With async tools on the Claude API, can I just leave the slow call out of my reply until it finishes? A video transcode is holding up two quick lookups.**

Don't omit it. When Claude requests several tools in one response, all the results go back in a single `user` message, and that holds for async tools too. What changes is the slow call's entry: it is a running result, which stands in for a call that is still in progress.

In your case, the `user` message carries the two finished lookup results plus a running result for the transcode. Once the transcode completes, you send its outcome in a later message.